**Q: If old tool results get cleared, won't Claude lose track of which files it already opened?**

The record of each call stays in the conversation. Tool-result clearing on the Claude API (the `clear_tool_uses_20250919` context edit) replaces old `tool_result` blocks, which hold a tool's output, with a short placeholder string. The preceding `tool_use` block, which holds the call itself, is left in place. The model therefore retains a record that it made the call and with what input, while the bulky response body is gone.

A simple hand-written Python implementation produces history like this, using its own placeholder text:

```
[tool_use]  read_file(/research/celegans_review.md)
[tool_result] '[cleared to save context]'
```

The path is still visible, so for a re-callable tool such as a file read, the agent can fetch the content again.